A price-comparison site has an agent check retailer listings at the top of every hour. The 9:00 check never appeared, nothing tried again at 9:05, and the 10:00 check ran normally. The developer wants to know what happened.

The job is a scheduled deployment in Claude Managed Agents (beta), which starts a session at each cron trigger and logs every attempt as a deployment run. When session creation is rate-limited, the attempt is recorded immediately as a `session_rate_limited_error` run and is not retried. The schedule tries again at its next occurrence. The Python SDK lists failed runs:

```python
for run in client.beta.deployment_runs.list(
    deployment_id=deployment.id,
    has_error=True,
):
    print(run.created_at, run.error.type, run.error.message)
```

Rate limits that hit the underlying API calls inside a running session are a separate matter, and the session handles those itself.